**Worked example: adding Google Cloud and Microsoft Foundry to a TypeScript project**

A team already calls the Claude API with `@anthropic-ai/sdk`, the Anthropic TypeScript SDK. It now wants to try three more platforms.

The first is Claude Models on Google Cloud (Google managed). Its package supplies the `AnthropicVertex` client:

```bash
npm install @anthropic-ai/vertex-sdk
```

Next comes Claude Models on Google Cloud (Anthropic managed). The name is similar, but the package differs, and its `AnthropicGoogleCloud` client is in beta:

```bash
npm install @anthropic-ai/google-cloud-sdk
```

This client accepts a workspace ID in two ways: as `workspaceId` in the constructor, or through the `ANTHROPIC_GOOGLE_CLOUD_WORKSPACE_ID` environment variable. The team sets the environment variable.

Microsoft Foundry is the third platform, served by the `AnthropicFoundry` client:

```bash
npm install @anthropic-ai/foundry-sdk
```

While editing dependencies, a developer also moves `@anthropic-ai/sdk` to a newer minor version and asks whether anything could break. It could, within limits. The package generally keeps to semantic versioning (SemVer), yet it allows these backward-incompatible changes in minor releases:

1. Changes confined to static types, which don't break runtime behavior.
2. Changes to library internals that are public in a technical sense but aren't meant or documented for external use.
3. Changes that the vast majority of users aren't expected to be affected by in practice.

Because of the first item, the developer compiles the project again before merging the upgrade.